**Q: I passed a Tunnels API key to Helm when installing our MCP tunnel, then deleted it from my laptop and our CI settings. It's gone now, right?**

It isn't. Helm records the key in its release history Secrets, so it can be recovered from the cluster until it's revoked. Removing your own copies leaves that record in place.

Have the key revoked before you start migrating from the research preview in Claude Enterprise. If you use such a key again later, have it revoked after that use too, each time. An Owner or Primary Owner does this in **Organization settings > Tunnels** by clicking **Manage keys** under **Tunnels API**.